Usage credits can be charged for a Fable request in Claude Code with no confirmation first. Interactive sessions can show a consent prompt that lets you stay on Fable with usage credits or switch to your default model, but two environments have no such step. One is an Agent SDK application that doesn't display the prompt. The other is non-interactive mode, which you enter with the `-p` flag. In both, a request that your plan and seat tier bill to usage credits is billed directly.